Does the application rewrite, trim or otherwise alter earlier turns before sending a conversation back to the Claude API? If so, there is more to consider than a possible prompt cache restart. The API checks some edits to history, and code that makes edits may have to be migrated to work with those checks. The feature that governs which edits are checked is preserved thinking, so a review of history-editing code should include a look at whether a preserved thinking migration is needed.